**Slack connector data path in Claude Desktop on 3P**

The Slack connection in Claude Desktop on third-party (3P) runs from the user's device to Slack without going through Anthropic. This is true whether users sign in through Anthropic's Slack app or through the organization's own Slack app. Message content has a second path, however. Slack messages that Claude reads or writes become part of the conversation, and the conversation goes to the configured inference provider.